Usage credits, once enabled on a Claude Pro, Max, or Ultra plan, take over when an included limit is fully used. The trigger can be any five-hour session limit, the weekly limit, or the Fable weekly limit on Max and Ultra plans. Requests then switch to pay-as-you-go billing at standard API rates and keep working. Usage continues until the monthly spend limit is reached, or until the balance runs out while auto-reload (automatic credit purchasing) is off.